In the lead-triage skill's happy-path example, from Anthropic's Small Business plugin, the follow-up email to sample lead Sarah Chen is only a draft. The example labels it "Draft shown. Not sent." Two placeholders remain for the owner to fill: `[Owner adds availability after booking]` in the body and `[Owner name]` at the sign-off. The draft's subject line is "Re: API limits question", and it proposes answering her question on a short call.